The Meta-Framework (Skill 9) of the scientific-problem-selection skill, in the bio-research plugin of Anthropic's knowledge-work-plugins repository, recommends different outputs for two kinds of meeting. At a thesis committee meeting, the researcher presents the 3-slide deck (Skill 8), walks through the decision tree (Skill 5), discusses risk mitigation (Skill 2) and shows parameter flexibility (Skill 4). At a lab meeting, the researcher uses the elevator pitch (Skill 8), shows decision tree updates (Skill 5), discusses the latest adversity and the response to it (Skill 6) and gets input on parameter strategy (Skill 4).